**Spotting omitted findings on unchanged code**

When a push starts another review of a GitHub pull request, Claude may notice problems in lines that have not been modified since the previous review and leave them unposted. Claude Code Review tallies those findings in the review body, its summary of the review. The sentence to look for ends with this wording:

```text
outside the scope of this re-review and not posted
```

Omitted nits and pre-existing findings are counted in a differently worded sentence.